A patent associate is looking at a long list of patents that might touch a client's new water-filter cartridge. She wants a structured comparison of the product against the strongest candidates before the partner reviews the file.

The fto-triage skill in Anthropic's ip-legal plugin, part of the claude-for-legal repository, has Claude build a claim-chart first pass for the 2–5 most plausible patents. The chart goes against each independent claim of those patents, element by element. The order is set: Claude does a literal read first, then flags doctrine-of-equivalents issues separately, so they are not mixed into the literal read, and it flags indirect or divided infringement.

The chart is part of freedom-to-operate (FTO) triage, not an FTO opinion. The skill never concludes that a product is clear to launch, and uncertain points are flagged for patent counsel to decide.